**Q: How do I tell from a Claude for Manufacturing run whether my dashboard actually got refreshed?**

A: Check the end of the run output. The plugin's live-dashboard rules close each run with a dashboard line in one of three forms: *Updated* with the URL, *Created* with the URL when the dashboard is new, or the fallback sentence saying the dashboard was not updated. A skill may say "updated" only when the publish call returned a URL in that same run. An update line looks like this: "Updated **Fairview: Operations Command Center** — `<url>`. Private to you until you share it." On the Quality Register, a sensitivity line follows the dashboard line.